**Q: Connected Scholar Gateway in Claude, restarted Claude Code. How do I confirm it came through?**

Run this command in Claude Code:

```
/mcp
```

Look for Scholar Gateway, Wiley's Beta research connector, in the claude.ai section of the list. If it isn't shown there, select "Show unused connectors" at the end of that section.

The check assumes that the earlier setup is complete. Scholar Gateway has to be connected in Claude first, and Claude Code has to be signed in with that same Claude account and then restarted. If you are signed in under another account, run `/login` to switch, restart Claude Code and run `/mcp` again.